**Using a Pydantic class with strict tool use in Python**

A Pydantic class can serve as both schema source and validator for strict tool use, the Messages API feature that makes Claude's tool input match a schema. The class sets `model_config = {"extra": "forbid"}`. The tool takes its `input_schema` from `model_json_schema()` and sets `"strict": True`. Finally, `model_validate()` checks `call.input`, the input Claude wrote, against the same class. Each `# ...` marks omitted code.

```python
class StampRequest(BaseModel):
    model_config = {"extra": "forbid"}
    # ...
    pe_license_number: str | None = Field(pattern=r"^PE-\d{5}$")
    # ...
stamp_tool = {
    # ...
    "input_schema": StampRequest.model_json_schema(),
    "strict": True,
}
stamp_request = StampRequest.model_validate(call.input)
```